**What does `vaults.delete` actually remove, the vault or a credential inside it? Claude Models on Google Cloud (Anthropic managed).**

It applies to the vault only, through `DELETE /v1/vaults/{vault_id}`. In the same way, `vaults.create` covers just `POST /v1/vaults`. Creating, changing or deleting a credential stored in a vault needs the Google Cloud IAM permission `vaults.update`:

```
POST   /v1/vaults/{vault_id}/credentials                   create
POST   /v1/vaults/{vault_id}/credentials/{credential_id}   change
DELETE /v1/vaults/{vault_id}/credentials/{credential_id}   delete
```

The predefined roles `roles/claude.user` and `roles/claude.admin` hold `vaults.create`, `vaults.update` and `vaults.delete`. A caller with only `roles/claude.viewer` gets HTTP 403 on each of these routes.